Can a history that has already become too large for a Claude model be rescued by asking for a summary? Not through a compaction request, because the conversation sent in that request has to fit the model's context window too. The practical approach is to watch the conversation's size and summarize ahead of the limit. This timing rule applies to on-demand compaction, the Claude API beta enabled by the `compact-2026-09-04` header, where the application itself picks the moment to send `"compaction": {"type": "summarize"}`.